Midway through a long session, a recipe-scaling app on `claude-haiku-5-5` trims its chat history by deleting one of Claude's reasoning entries from the middle. The next Claude API call returns a 400:

```text
messages.1.content.0: Invalid `signature` in `thinking` block. The block is bound to a different conversation. Remove the block, or set `thinking.block_binding.prefix_mismatch_behavior` to "drop_block".
```

This message comes from the prefix check, which models with preserved thinking apply to the `thinking` blocks sent back in the history. A block fails in two kinds of cases: content ahead of it was changed after Claude produced it, or a thinking block between others was omitted or moved. The recipe app's trimming is the second kind. The full error text deserves a read, since it can continue by naming what changed. Other errors can look similar, so the developer should match the wording first.